**Which way of streaming should be my default in the Claude Python SDK?**

*I've seen streaming done two ways with the Claude API in Python, and I honestly can't tell which I'm meant to reach for. I want live text on screen, and I also want the complete message afterwards.*

Use `messages.stream()`, the recommended helper. It accumulates state while the response comes in, and it exposes both things you asked for: `text_stream` yields the text chunks, and `get_final_message()` returns the accumulated message.

```python
with client.messages.stream(
    model="claude-opus-5-6",
    max_tokens=64000,
    messages=[{"role": "user", "content": "Write a story"}]
) as stream:
    for text in stream.text_stream:
        print(text, end="", flush=True)
    message = stream.get_final_message()
```

The other form you saw, `messages.create()` with `stream=True`, returns raw events and doesn't assemble a final message for you.